# Worked example: usage per model for two cost codes

A finance analyst wants token totals for claude.ai Projects tagged with cost code `CC4410` or `CC4420`, split by model. The tool is `GET /v1/organizations/analytics/usage`, a beta Claude API endpoint that needs an API key with the `read:analytics` scope or an Admin API key and returns 400 to organizations with HIPAA readiness enabled.

```
GET /v1/organizations/analytics/usage?starting_at=2026-03-02T08:30:00Z&ending_at=2026-03-06T17:45:00Z&tags[claude_project][cost_code][]=CC4410&tags[claude_project][cost_code][]=CC4420&group_by[]=model
```

**Tags.** The `claude_project` form checks the tags of the Project that the usage ran in. Both values belong to one key, so they combine with OR. Adding a second key would combine with AND, requiring both keys to match. An empty value, `tags[claude_project][cost_code][]=`, selects usage that has no value for `cost_code`. The request uses 2 of the 20 values allowed across all keys.

The alternative form, `tags[claude_apps][cost_code][]=CC4410`, matches whatever value `tags.claude_apps[cost_code]` shows as a `group_by[]` entry.

**Models and products.** Neither `models[]` nor `products[]` is present, so all models and all product surfaces are included. Each could list up to 100 items to narrow the report. The `group_by[]=model` entry gives per-model rows.

**Time.** No `time_bucket_width` is set, so each row totals the range with both ends rounded down to the hour: 08:00 on March 2 to 17:00 on March 6.

**Before sending.** The analyst cannot use a parent organization's API key, because a tag filter then gets a 400, as it does where the organization can't use these tags. The key name and both cost codes are part of the URL and can show up in request logs.